**A carried-over setting blocks startup**

A podcast network reuses its old configuration when moving its show-notes agents to another release. Startup fails, and the log objects to one of the settings by name.

Self-hosted Claude Managed Agents reports this with a message of the following form:

```text
'server' has invalid keys: {setting}
```

The release being started has no setting called `{setting}`. The developer deletes the setting that the message names and then runs the same command that failed.

The network deploys on Kubernetes, so she opens the server values file and looks under `server.config`, which is where the server's settings are kept. After removing the named entry there, she repeats her command as it was.